**Q: Weekend project: a few scripts that call Claude, run by me on my home PC. The tutorials I remember all began by pasting in a key. Still true?**

For code that runs on your own computer while you work, the method to choose is CLI sign-in, which involves no key. Install Claude's command-line tool, `ant`, and then sign in:

```bash
ant auth login
```

From then on your code calls the Claude API under your own identity, and its access is confined to one workspace, the one you pick during sign-in. This applies to accounts in the Claude Console (`platform.claude.com`). One leftover from those tutorials can interfere: when `ANTHROPIC_API_KEY` is set, the SDK and the CLI use that key and don't look for your sign-in.